`/plugin` and the `init` event are the two places to confirm a Claude Code plugin rollout. On a single machine, start Claude Code and run `/plugin`, which lists the marketplace (the plugin catalog) and its plugins. In CI, run `claude -p` with streaming JSON output, and read the `plugins` field of the `init` event to see what loaded:

```bash
claude -p "hello" --output-format stream-json --verbose
```